**Organization webhooks refuse my admin token, yet other workspaces are reachable**

*My `org:admin` token is bound to our staging workspace. It manages production's workspace members fine, but `/v1/organizations/webhooks` won't take it.*

Both results are expected. On Anthropic's Admin API endpoints, an `org:admin` OAuth token isn't confined to the workspace it's bound to, which is why it reaches beyond staging. Organization webhooks are the exception: a token bound to any workspace other than the Default Workspace can't use `/v1/organizations/webhooks`.

Three credentials do work there:

- an Admin API key (`sk-ant-admin...`)
- an `org:admin` token bound to the Default Workspace
- an `org:admin` token bound to no workspace

For the last one, log in with the `ant` CLI under a new profile with `--scope "org:admin"` and no other scope, plus `--base-url https://api.anthropic.com`.